Two routes lead to the starting score of a new eval for a Claude app. When the pilot, the early trial run, happened to include every input, its results are reused. In any other situation, all inputs are run against the model that matters to the user. The resulting figure is the baseline number. It joins the reviewed inputs, the validated grading method and the runnable script as the outputs of the claude-api skill's `/claude-api build-eval` workflow.